Bigin by Zoho CRM is a connector listed in the Claude marketplace, where it can be added to Claude. CRM stands for customer relationship management, the practice of keeping track of customers and sales. The listing sums up the connector's purpose in one line: "Simplify sales and customer management for small businesses." Small businesses are the audience that line names.